`generate_tool_call_response()` / `generateToolResponse()` is the error interception hook in the Claude SDK tool runner, the beta helper that executes your tool functions and feeds their results to Claude in a loop. It lets you inspect a tool result before that result returns to Claude. After looking at it, your code can stop early or handle the result itself.